Tomás opens a pane from a coworker's Claude Code mod to choose an output format and sees a single line: Format, Markdown and a small down arrow. He was told there were three choices and wonders where the others went. He is looking at a closed `Select`, the mod element for picking one option among several. In its closed state a `Select` displays just its label and whichever option is current. When it is open, all the options are listed under the label, with one marked; in the terminal that mark is inverse video. Once Tomás picks an option, say HTML, the list closes again and the line now shows HTML as the current option. Like a mod's other controls, `Button` and `Input`, a `Select` is reached with Tab and used while it has the focus.